**Worked example: mapping a reporting job to Zoom Virtual Agent endpoints**

Suppose a developer is asked to pull five kinds of data about a Zoom Virtual Agent (ZVA): engagements, query details, variable details, surveys and transcripts. The Virtual Agent reference in the Zoom plugin for Claude shows that these five match the five operations of the Report tag. Each one is a GET request under `/virtual_agent/report/`.

Three of the items sit at or below the `engagements` path:

```
GET /virtual_agent/report/engagements
GET /virtual_agent/report/engagements/query_details
GET /virtual_agent/report/engagements/variables
```

The first line gets ZVA engagements and has the operation ID `GetZVAEngagements`. The second gets ZVA query details and is called `GetZVAQueryDetails`. The third gets ZVA variable details, and its ID, `GetZVAengagementvariabledetails`, is lowercase after `GetZVA`, unlike the other four Report IDs.

The other two items sit directly under `report`:

```
GET /virtual_agent/report/surveys
GET /virtual_agent/report/transcripts
```

`GetZVASurveys` is the operation ID for the surveys request, and `GetZVATranscripts` is the one for transcripts.

One task remains before implementation. In this API, scope names are set operation by operation, and they are frequently granular. The reference therefore advises checking the Zoom API Hub operation page for the exact scopes. For this job, that means the developer looks up the scopes for each of the five operations.